Her first call to add a website rule for Claude fails, and the platform engineer at a dental clinic network wants to check the prerequisites before debugging further. The tool she is using is the Claude Tag API, which manages a Bundle's domain entries: the allow and block rules for the hosts that Claude's requests go to.

She has three things to confirm. The API is in beta and is offered to Claude Enterprise organizations only, so her organization has to be one. The credential on requests to the domain endpoints must be an Enterprise Admin API key. Each request also has to carry the Claude Tag API headers, and the beta header value is:

```
experimental-claude-tag-2026-10-21
```

With those in place, she sends requests to URLs that begin with `https://api.anthropic.com/v1/organizations/claude_tag/bundles/{bundle_id}`.